A developer does not have to tell Claude Code which GitHub Enterprise Server (GHES) host a project lives on. The git remote of the current working directory supplies the hostname, and the cloud session goes through the instance that the organization's Owner connected (Team and Enterprise plans). In practice, the developer runs `git clone git@github.example.com:platform/api-service.git` with the real host and repository path, enters the checkout with `cd api-service`, and hands over the task with the `--cloud` flag:

```bash
claude --cloud "Add retry logic to the payment webhook handler"
```